Paying Opus rates on every turn is wasteful when only some turns of an agent's work call for high intelligence. The Claude API offers a way to run an inexpensive model as the driver that handles the routine steps and asks a stronger model for help whenever it lacks the confidence to finish a task, so the higher price applies only to those consultations. The feature behind this arrangement is the advisor tool, a beta turned on with `advisor-tool-2026-03-01`.